`stop_reason`, `stop_sequence` and `stop_details` appear together in a Claude Messages API response, next to a `usage` object that reports token counts as `input_tokens` and `output_tokens`. In the Claude Platform quickstart's example reply from `claude-opus-5-6`, `stop_reason` is `"end_turn"` while `stop_sequence` and `stop_details` are both `null`. The relevant excerpt of that reply:

```json
{
  "stop_reason": "end_turn",
  "stop_sequence": null,
  "stop_details": null,
  "usage": {
    "input_tokens": 21,
    "output_tokens": 305
  }
}
```